The `/start` command belongs to the Bio Research plugin for Claude, a package of research tool integrations and analysis skills for life science researchers. Running it shows the tools that are available and helps the user get oriented:

```
/start
```

The plugin's marketplace listing gives `/start` as an example of the plugin's commands, using the phrase "commands like /start."